The token from Azure's directory is finally arriving in an auction house's lot-description service, and the developer is unsure what comes next. Is this the credential that goes on requests to Claude?

It is not. With Workload Identity Federation for Microsoft Entra ID, the Entra-issued token is the input to an exchange, and the result of the exchange is what calls the Claude API. At runtime the service does three things:

1. It obtains its JSON Web Token from Entra.
2. It sends that token to `POST /v1/oauth/token`.
3. It calls Claude with the Anthropic access token that comes back.

The returned token is short-lived and has the form `sk-ant-oat01-...`, which makes it easy to tell apart from the Entra token. The exchange relies on earlier setup at Anthropic: the tenant's Entra issuer, a service account, and a federation rule that matches the token's claims.